**`VERTEX_REGION_CLAUDE_*`: per-model region overrides**

The `VERTEX_REGION_CLAUDE_*` environment variables override the region for an individual model in Claude Code on Google Cloud's Agent Platform (formerly Vertex AI). Use them when `CLOUD_ML_REGION=global` and a model doesn't support global endpoints. Most model versions have a corresponding variable. Two examples in Bash or Zsh:

```bash
export VERTEX_REGION_CLAUDE_HAIKU_4_5=us-east5
export VERTEX_REGION_CLAUDE_4_6_SONNET=europe-west1
```

The Agent Platform Model Garden shows which models support global endpoints and which are regional only.